**Your next message when the last reply came from a backup model**

A user has a follow-up, but the previous reply on your Claude API message thread (beta) was written by a fallback model and so wasn't stored. Sending only the follow-up won't work. Assemble the full history, append the fallback reply and the follow-up, and then decide whether to repeat your original `model`, `fallbacks`, and parameters or move to the model that answered. In both cases the vehicle is a new create request that still carries the `server-side-fallback-2026-07-01` beta header:

```json
"thread": {"type": "create"}
```